Anthropic's guide "Claude for the financial industry" says that in wealth and asset management Claude handles document production so the portfolio manager can spend time on judgment calls. It says this can enable higher AUM (assets under management) per advisor, reduced reporting time and lower recon (reconciliation) error rates. The illustrative use cases are portfolio reporting and investment committee memos, LBO model build and review, performance decks, and month-end close and reconciliation support.